A screenwriting assistant stores long drafting sessions and replays them to the Claude API with thinking turned off. One session of many dozen turns is refused, and the developer dreads reading all of it to find the culprit. The error has this form:

```text
messages.{i}: output_config.effort '{level}' differs from the '{current}' in effect before it; effort cannot change when thinking is disabled on this model. Use effort '{current}', or enable thinking.
```

The message does the searching. `messages.{i}` identifies the message that carries a per-message effort change, `{level}` is the level that it tried to set, and `{current}` is the level in force beforehand. Such a change is refused with a 400 `invalid_request_error` while thinking is off, a state that includes `"between_tools"` on Claude Sonnet 5.5.

The developer can delete the change from that message, or use adaptive thinking: omit `thinking` or send `{"type": "adaptive"}`.